`anthropic-cmek-client-us` is Anthropic's multitenant application for customer-managed encryption keys (CMEK) on Azure Key Vault. It is the application that receives access to the key you create for Claude Platform or Claude Enterprise. Its client ID is `8635ae1a-3e5d-44e8-a4ed-e0f614466f87`. The application asks for no Microsoft Graph permissions. Use this name and client ID only, and never a name or ID that arrives by email or chat.